**Architecture conversation: a Python backend that reacts when Claude Managed Agents sessions change state**

*Two engineers plan a service that updates a dashboard.*

**Mara:** I'd rather not hold a stream open per session just to notice a state change.

**Tom:** Then use webhooks, the third option after streaming and polling. We register an HTTPS endpoint in the Console, and Anthropic POSTs session state transitions to it. The deliveries are HMAC-signed.

**Mara:** Does the POST include the agent's output?

**Tom:** No. The payload is thin, IDs only. For content we read the event list at `GET /v1/sessions/{id}/events`, which takes the query parameters `limit`, defaulting to 1000, and `page`.

**Mara:** I can write that with `httpx` and `httpx.Timeout(120)`.

**Tom:** That value doesn't mean two minutes in total. In `httpx` and `requests` the timeout is a per-chunk read timeout that resets whenever a byte arrives, and neither library has a total wall-clock setting. Heartbeats, a wedged chunked-encoding body or a misbehaving proxy can hold the call indefinitely. On raw HTTP we would track `time.monotonic()` in the loop and cancel overruns ourselves, with a watchdog thread or like this:

```python
# http is a configured httpx.AsyncClient
resp = await asyncio.wait_for(
    http.get(f"/v1/sessions/{session_id}/events", params={"limit": 1000}),
    timeout=30,
)
```

**Mara:** Is there a reason to skip the SDK?

**Tom:** We have none. `client.beta.sessions.events.list()` does the paginated polling and `client.beta.sessions.events.stream()` does Server-Sent Events, and both handle timeout and retry sanely.

**Mara:** So the webhook is the trigger, and `list()` fetches the events.